**Claude Code seems to inject notices about changed files mid-chat. Are those cached, even on Bedrock?**

Yes, by default. Claude Code appends system context during a conversation, file-change notices for instance, and marks that block for caching on every provider and connection. The exception is when you set `CLAUDE_CODE_DISABLE_EXPERIMENTAL_BETAS`, which causes the block to be sent uncached.

When you connect at the provider's own endpoint, Amazon Bedrock (its Mantle endpoint included), Google Cloud's Agent Platform and Microsoft Foundry all cache the block just as the Claude API does. Behind a gateway or base-URL override, the outcome depends on how that gateway handles the cache markers.